For a data-cleaning agent used by weather researchers, the main model changed to `claude-opus-5`, while the helper that suggests strategy stayed `claude-opus-4-8`. Requests now fail with a 400.

The helper is configured through the Claude API advisor tool (beta, header `anthropic-beta: advisor-tool-2026-03-01`), where the top-level `model` is the executor and the tool's `model` is the advisor. Six executors share one list: `claude-opus-5-6`, `claude-sonnet-5-6`, `claude-opus-5-5`, `claude-opus-5`, `claude-fable-5` and `claude-mythos-5`. They accept `claude-mythos-5-2`, `claude-fable-5-2`, `claude-mythos-5-1`, `claude-fable-5-1`, `claude-mythos-5`, `claude-fable-5`, `claude-opus-5-6`, `claude-opus-5-5`, or `claude-opus-5`. `claude-opus-4-8` is not among them.

```json
{"type": "advisor_20260301", "name": "advisor", "model": "claude-opus-5-5"}
```

One exception extends the list: a `claude-sonnet-5-6` executor also accepts `claude-sonnet-5-6` as its own advisor, which the other five executors do not. Claude Opus 5.6 as advisor returns a 400 unless the organization meets its data retention requirement.